After a rushed migration, a data-analysis notebook product silenced its "bound to a different conversation" 400 errors on Claude Opus 5.6 with one setting. The developer is now tempted to leave it on for good and keep rewriting old messages.

```json
{
  "thinking": {
    "type": "adaptive",
    "block_binding": { "prefix_mismatch_behavior": "drop_block" }
  }
}
```

This setting, sent with the header `anthropic-beta: thinking-binding-controls-2026-08-01`, changes what happens when the prefix check fails. That check verifies that the `system` prompt, `tools` and messages before a returned thinking block are unchanged. With `"drop_block"`, the request succeeds, but the reasoning in the failing blocks is gone from it.

It has a cost too: dropping blocks can raise output tokens, which is why `"drop_block"` is a stopgap. The lasting fix for the notebook is to replace each history edit with an append-only pattern, where new content goes at the end.